**What Claude Code shows when the slash command filter finds nothing**

As you add letters after `/` in a Claude Code session, the command menu narrows, and it can reach a point where no entry fits your text. One way to get there is to type a command that isn't available to you, since Claude Code omits most of those from the list. In that no-match state, Claude Code displays this message:

```
No commands match "/name"
```